**Troubleshooting: a Claude Code project thread has stopped making progress**

This entry covers threads, the per-task sessions that Claude starts inside a Claude Code project (public beta on Pro, Max, Ultra, Team, and Enterprise plans). A local thread is one running on your computer through Remote Control instead of in the cloud.

**Symptom: you told Claude to proceed, and nothing moved.**
The thread is probably holding a permission prompt. That prompt sits inside the thread, and the thread waits until it's answered there. Permission given in the project conversation doesn't release it. Open the thread and respond to the prompt.

**Symptom: a local thread asks for permission although you expected it not to.**
Local threads normally run in auto mode, in which Claude edits files and runs commands in the folder without asking each time. If auto mode is turned off or unavailable in that computer's Claude Code, the thread runs without it. Each prompt it raises then waits in the thread for your reply.

**Symptom: a local thread went quiet while you were away.**
Look at the laptop icon in the thread's header, which shows whether your computer is connected. Clicking it reveals the folder the thread is using and lets you turn the connection off. Two causes are worth telling apart:

* The computer went to sleep. The thread pauses for as long as it sleeps.
* The desktop app or `claude remote-control` quit. The thread stops.

**Prevention for sleep.**
In the Claude desktop app, open **Settings > Code** or **Settings > Claude Code** and set the **Keep computer awake for Claude Code** dropdown to **While Remote Control is on**. This keeps the computer from sleeping on its own.